# Following a background task from progress to finish in the Python Agent SDK

A background task is work that the Claude Code CLI tracks outside the main turn. Bash commands started with `run_in_background`, Monitor watches and background subagents all belong to this group. The Python Agent SDK describes the middle and the end of such a task with two dataclasses, and both subclass `SystemMessage`.

While the task runs, `TaskProgressMessage` arrives periodically. It identifies the task with `task_id`, states the current status in `description`, and carries `usage`, `uuid` and `session_id`. Two fields are optional and default to `None`: `tool_use_id`, the associated tool use, and `last_tool_name`, the tool the task used most recently.

When the task completes, fails or is stopped, the SDK emits `TaskNotificationMessage`:

```python
@dataclass
class TaskNotificationMessage(SystemMessage):
    task_id: str
    status: TaskNotificationStatus  # "completed" | "failed" | "stopped"
    output_file: str
    summary: str
    uuid: str
    session_id: str
    tool_use_id: str | None = None
    usage: TaskUsage | None = None
```

Here `status` names the outcome, `summary` sums up the result, and `output_file` is the path to the task's output file.

Both messages report tool calls, elapsed time and tokens through a `TaskUsage`, a `TypedDict` with the keys `total_tokens`, `tool_uses` and `duration_ms`. The field is required on a progress message and optional on a notification, so code that handles notifications has to allow for `None`. The token figure also has a narrower meaning for subagents than its name suggests. In a `TaskProgressMessage`, a subagent's `total_tokens` covers its latest API request, and in a `TaskNotificationMessage` it covers the subagent's final API request.